**Q: I've synced a lot of mail into the email-agent demo from claude-agent-sdk-demos, and I've always thought schema migrations wipe your tables. Will I lose my emails if I run one?**

You won't. Database migrations in the email-agent demo of the anthropics/claude-agent-sdk-demos repository are additive, meaning they don't delete data. The emails stored in the SQLite file `database/emails.db` remain after a migration runs.

The `add-imap-uid.sql` migration shows the pattern: it adds an `imap_uid` column to the `emails` table for IMAP server UIDs. Your existing emails stay in place and have `NULL` in the new column, while emails synced after the migration have UIDs populated. It's the same SQL file whether you apply it with the SQLite CLI, `bun run -e`, or TypeScript.